**Testing an AWS STS federation setup by hand**

To check that an AWS workload's Workload Identity Federation configuration for the Claude API works, perform the token exchange manually from inside that workload and read what comes back. The exchange goes to `https://api.anthropic.com/v1/oauth/token` and needs a JSON Web Token issued by AWS STS for the audience `https://api.anthropic.com`. A regional request for a 300-second RS256 token, printed as plain text, supplies it through the AWS CLI's `get-web-identity-token` command:

```bash
aws sts get-web-identity-token --region us-east-1 \
  --audience "https://api.anthropic.com" \
  --signing-algorithm RS256 --duration-seconds 300 \
  --query WebIdentityToken --output text
```